Every time the engineering team at a logistics company adds a Plugin to its shared catalog, Devraj opens a ticket to remind himself to set how it should be installed. He has missed a few, and the checklist keeps growing.

His Claude Enterprise organization can drop the checklist by giving the marketplace a default. Calling the Plugins API's Update Plugin Marketplace endpoint, `POST /v1/organizations/plugin_marketplaces/{marketplace_id}`, with a `default_installation_preference` makes that value the organization-wide setting for each Plugin in the marketplace that has no setting of its own. Plugins added afterward are covered too, so next month's additions pick up the default without another request. Plugins that already carry an individual setting keep it. The call needs an Admin API key with the `write:plugins` scope and applies only to marketplaces the organization owns, not to a member's personal one.